# Getting JSON out of the Anthropic Python SDK: which method, on which object

Similar names sit on different objects in the Anthropic Python SDK, so the right call depends on what you are holding.

**You hold a response model.** `client.messages.create(...)` returns a Pydantic model, and two helpers convert it:

```python
message = client.messages.create(
    max_tokens=1024,
    messages=[{"role": "user", "content": "Hello, Claude"}],
    model="claude-opus-5-6",
)
json_str = message.to_json()  # JSON string
data = message.to_dict()  # dictionary
```

**You hold a response from `.with_streaming_response`.** This property, used as a context manager, defers reading the body. `.json()` belongs to the methods that read everything at once, along with `.read()` and `.text()`. For pieces, use `.iter_bytes()`, `.iter_text()` or `.iter_lines()`. For the object that the method normally returns, use `.parse()`. With the async client, enter the block with `async with`, iterate with `async for`, and await the remaining methods.

**You hold a response from `.with_raw_response`.** The synchronous client gives an `APIResponse`, and its `.http_response` attribute is the `httpx2.Response`. The async client gives an `AsyncAPIResponse`, on which `.json()` must be awaited, as must `.parse()`, `.read()` and `.text()`.

**You called an undocumented endpoint.** Pass the path first, set `cast_to` to `httpx2.Response`, put the payload in `body`, and call `.json()` on the result:

```python
import httpx2

response = client.post(
    "/foo",
    cast_to=httpx2.Response,
    body={"my_param": True},
)
print(response.json())
```

In both snippets, `client` is an `Anthropic()` instance.